An agency's Mac administrator approved Xcode's tool server so that Xcode could launch Claude Code. The developers still find that server blocked. The agency also keeps a list of which tool servers staff may use, and nobody updated it.

Two Claude Code settings are involved. `allowedMcpConfigFlagServers` (v2.1.359 or later) lets an app pass named MCP servers with `--mcp-config` while `disableSideloadFlags` is on. `allowedMcpServers` is the allowlist, and it blocks `--mcp-config` servers that match no entry. When the allowlist is set, the app's server has to appear in it as well. For Xcode in its default location, the entry is:

```json
{ "serverCommand": ["/Applications/Xcode.app/Contents/Developer/usr/bin/mcpbridge"] }
```

If the agency lists its other stdio servers, those started by a command, by name, the administrator uses this entry instead:

```json
{ "serverName": "xcode-tools" }
```

The choice matters because any `serverCommand` entry makes every stdio server need a `serverCommand` match.